Buyer intent, website visitor intelligence, news, trigger events, technologies in use and industry insights are all mentioned in one Claude marketplace listing for sales and revenue teams. Its tool list carries the names `BomboraIntentTool`, `VisitorIntelligenceTool`, `NewsAndTriggersTool`, `TechnologiesInUseTool` and `IndustryOverviewTool`, along with `ProximityTool` and `UCCFilingTool`. These seven tools are part of the D&B Hoovers connector for Claude.